Versions 1.260916 on iOS and 1.261123 on Android are the thresholds that determine whether a Claude mobile app puts chat search terms in the request URL. Below them it does, and a Claude Enterprise organization might then have those terms recorded in logs that its customer-managed encryption key (CMEK) doesn't cover. The feature concerned is chat search, in Claude for iOS before the first version and Claude for Android before the second.